**Q: I want custom Claude Code telemetry on Google Cloud that I can query with SQL. Where do I start, and what do I get?**

Start with the Claude Code OTel quickstart (OTel is short for OpenTelemetry). It configures Claude Code to export OpenTelemetry straight to the Google Cloud Observability suite, including Cloud Logging and Cloud Monitoring.

The quickstart also routes logs into partitioned BigQuery tables, with one table per event type: API requests, tool decisions, tool results, assistant responses and completed hook executions. SQL queries ship with it as well. They cover spend per developer/model, tool success and latency, hook wait time, and analytics at the per-turn and per-session level.